**An identity for the nightly job**

A property-listing site runs a nightly job that asks Claude to write descriptions for new apartments. The team's workaround is a made-up staff member called "listings bot", invited to the organization as though it were a person.

A Claude Console organization, the kind used for building with the Claude API, has service accounts for this purpose. A service account is an identity for a program instead of a person. It sits in the organization alongside members and Developer API keys.

Code comes to act as a service account in either of two ways: it uses Workload Identity Federation, or it uses a service account key. The team can set up a service account for the listings job, have the job authenticate by one of those two methods, and retire the pretend staff member. The job's calls are then made as the service account.